A training coordinator runs a computer lab where students should draft and brainstorm with Claude but never point it at folders on the lab machines. In Claude Desktop on third-party (3P), the administrator sets `allowedWorkspaceFolders` in the managed configuration to an empty list:

```json
[]
```

No folders may then be attached, and Code sessions don't start, so this value doesn't suit a class that needs them. The agent can still create files in its own sandbox scratch space and work with the files that Claude Desktop keeps for the user, such as skills, live artifacts, and memory notes.

The agent cannot read or write the rest of the filesystem, with one exception: programs that run as the user, such as local MCP servers, plugin hooks, and mods, can still reach it. The coordinator should check which of those the lab machines have.